**Support reply: "Why can't I use the newest Claude models for computer use on Amazon Bedrock?"**

Thanks for writing in. You asked about running the computer use tool, which gives Claude screenshot, mouse and keyboard control of a desktop you operate, with Claude Opus 5.6, Claude Fable 5.2 or Claude Sonnet 5.6 on Amazon Bedrock.

Computer use has no single status across Claude Platform. It is available on some models and in beta on others, and every platform keeps a model list of its own. Amazon Bedrock and Amazon Bedrock (bedrock-runtime) count as two platforms with two lists.

Here is where your three candidates stand:

- **Claude Opus 5.6 and Claude Fable 5.2** are absent from the Amazon Bedrock list, and from Microsoft Foundry (hosted on Azure) too. Both are available on Amazon Bedrock (bedrock-runtime), Claude Platform on AWS, the Claude API, Claude Models on Google Cloud (Anthropic managed and Google managed) and Microsoft Foundry (hosted on Anthropic).
- **Claude Sonnet 5.6** has exactly one gap, and it is Amazon Bedrock. The other seven platforms carry it, including bedrock-runtime, Claude Platform on AWS and both Foundry hostings.

You have two ways forward. To keep one of those three models and stay with AWS, move the workload to Amazon Bedrock (bedrock-runtime) or Claude Platform on AWS. To stay on Amazon Bedrock and use a Fable model, take Claude Fable 5.1 or Claude Fable 5. Both are available there without beta status, as they are on bedrock-runtime, Claude Platform on AWS, the Claude API, both Google Cloud offerings and Foundry (hosted on Anthropic). If you later add Microsoft Foundry (hosted on Azure), note that neither Fable 5.1 nor Fable 5 is listed for computer use there.